**Atlas just gave me a Voyage AI model API key. Should I paste it into my Python script, or is there an environment variable for it?**

Both work. The environment variable is named `VOYAGE_API_KEY`, and setting it is the convenient route:

```bash
export VOYAGE_API_KEY="<your model API key>"
```

Once it's set, the `voyageai` Python client reads it automatically, so the constructor needs no arguments:

```python
import voyageai

vo = voyageai.Client()
```

If your program gets the key some other way, hand it over through the `api_key` argument instead:

```python
vo = voyageai.Client(api_key="<your model API key>")
```

Either way, a model API key created in MongoDB Atlas needs version 0.3.7 or later of the `voyageai` package. Voyage AI is a third-party provider here, since Anthropic has no embedding model of its own.